Whether a company builds a single analytics agent or many scoped ones depends on how comfortable it is with access controls and internal data privacy. The trade-off arises because more context often makes agents perform significantly better, while wide access to data conflicts with the governance posture of most companies. This reasoning belongs to Anthropic's data team and appears in "How Anthropic enables self-service data analytics with Claude," dated June 3, 2026.